Contacting support within the last 48 hours is one reason a recipient should not be sent an email from a sequence. Having unsubscribed from marketing is another, and so is already being enrolled in a different active sequence. Any one of the three is grounds to hold the message back. They are the suppression rules of email-sequence, a skill in the Marketing plugin that Anthropic publishes in its knowledge-work-plugins GitHub repository.